A speech researcher wants to study the sound and picture of live sessions with her own code, so she needs the unprocessed media and has to know what format it arrives in. The Zoom Video SDK for Linux exposes this through its raw data interfaces, as listed in the API reference of the Zoom plugin for Claude.

Audio comes through `AudioRawData`, the audio raw data handler, and its format is PCM. Video comes through `YUVRawDataI420`, the handler for YUV raw data in I420 format. Two related classes work on the video side: `YUVProcessDataI420` carries YUV processing data, and `IYUVRawDataI420Converter` is the I420 YUV converter.

Her plan follows from those formats. The audio part of her program reads PCM by way of `AudioRawData`, and the video part expects I420 YUV by way of `YUVRawDataI420`.